# Five mistaken beliefs about the `coordinator` type in Claude Managed Agents

The `multiagent` field of a Managed Agents agent (beta) has two types: the older `{"type": "coordinator", "agents": [...]}` and the newer `multiagent_20261001`. These beliefs about them cause bugs.

**"A coordinator-type agent can start a workflow run if the prompt tells it to."** It cannot. A workflow run is the server's background execution of an agent-written program that drives many agents, and the `coordinator` type only delegates to the agents it lists. Runs require `multiagent_20261001`.

**"Every platform allows the move."** Amazon Bedrock takes only the `coordinator` type in `multiagent`, and advisor models are not available there.

**"Changing `type` keeps the other settings."** The block is replaced in full, and an omitted member gets its default. Send everything in one `agents.update()`. Running the update does not alter existing sessions, which retain the old block.

**"Workflows stay off until requested."** On `multiagent_20261001` they are enabled by default. `"workflows": {"type": "enabled"}` states that explicitly, `"workflows": {"type": "disabled"}` switches them off, and silence means on.

**"Listing agents is enough to restrict delegation."** `inline_agents` is on by default and lets the agent define agents of its own. Keeping the old listed-only behavior takes this shape when workflows are on:

```python
multiagent = {
    "type": "multiagent_20261001",
    "subagents": {"type": "enabled",
                  "predefined_agents": [reviewer.id, test_writer.id],
                  "inline_agents": {"type": "disabled"}},
    "workflows": {"type": "enabled",
                  "predefined_agents": [reviewer.id, test_writer.id],
                  "inline_agents": {"type": "disabled"}},
}
```

The agents appear twice because a run's workflow draws on `workflows.predefined_agents` and does not use the roster.